**intent.md in the Plan stage**

`intent.md` is the file that holds the output of the Plan stage in the AI-native software development lifecycle (SDLC) described by Claude Academy's playbook. Claude synthesizes pain points straight from the sources and captures them in this file, which is both human readable and machine actionable. In the traditional SDLC, by contrast, a committee gathers requirements, workshops and sign-offs distill them, and people write them up by hand.